A board game publisher's rules-question bot stopped answering in January 2026. Its config names `claude-3-opus-20240229`, with Claude Haiku 3.5 listed as a backup.

The cause is a model retirement. Claude Opus 3 was retired on January 5, 2026, and all requests to it return an error. Anthropic recommended upgrading to Claude Opus 4.5, which offered significantly improved intelligence at a third of the cost, so the fix is to point the bot at the newer model. Researchers could request ongoing API access to Claude Opus 3 through the External Researcher Access Program.

The backup needs attention too. Claude Haiku 3.5's deprecation was announced on December 19, 2025, and it was retired on the Claude API on February 19, 2026, while remaining available on Amazon Bedrock and Google Cloud. Claude Haiku 4.5 was its recommended replacement.